**One approval handler, two kinds of run**

A solar-panel installer's quoting tool uses Claude in two ways. An estimator sometimes follows a run on screen, and a batch also recalculates old quotes after the office closes. The developer must decide what happens when the assistant stops to ask permission.

On Claude Managed Agents, this pause comes from the `auto` permission policy, set on the agent's toolset (Python SDK):

```python
{
    "type": "agent_toolset_20260401",
    "default_config": {"enabled": True, "permission_policy": {"type": "auto"}},
    "configs": [
        {"name": "web_fetch", "enabled": False},
        {"name": "web_search", "enabled": False},
    ],
}
```

Under `auto`, a tool call can pause and wait for approval. The application replies from the loop in which it streams the session's events. While the estimator is present, the loop can pass on that person's decision. For the after-hours batch, where nobody is watching, the answer is `deny`. In neither mode should the code answer `allow` to every paused call.